Adding a third backend action to a climbing gym's class-booking bot took an afternoon, and little of that time went to the action itself. The developer was busy catching exceptions, packaging each reply for Claude, and keeping the chat history in order inside a `while response.stop_reason == "tool_use"` loop.

Moving to the tool runner in the Claude Python SDK, `client.beta.messages.tool_runner()` (a beta interface), takes those three chores away:

- **Error wrapping.** No `try/except` around tool execution is needed.
- **Result formatting.** The developer builds no `tool_result` blocks, the blocks that carry a tool's output back to Claude.
- **Conversation management.** Nothing has to be appended to a `messages` list between turns.

The SDK does all three internally. What remains is the tools, written as functions decorated with `@beta_tool`, and one call ending in `.until_done()`, which returns the final message.